**`/btw` memory of earlier side questions in Claude Code's terminal overlay**

`/btw`, Claude Code's command for side questions kept out of the conversation history, has some memory of its own. When it runs in the terminal's dismissible overlay for a local session, Claude sees your newest 20 `/btw` exchanges in addition to the main conversation. Those exchanges stay visible to Claude until you clear them or exit Claude Code. Pressing `x` in the overlay clears the list of earlier exchanges.